An IT help desk lead has a problem with the form that staff use to report trouble: every ticket arrives with no sign of how urgent it is or which team sent it. The form is already in use, so he wants to change it and keep it.

The Jotform connector for Claude lets users edit existing forms at any time through conversation. They can add, remove and reorder fields, and they can customize layouts and themes. An example prompt in Jotform's marketplace listing matches his case: "Update my IT Support Request form by adding a priority dropdown and department selector." He sends that request in Claude. If he later decides that priority belongs at the top, he can ask to reorder the fields, and he can ask to remove a field that nobody fills in.